Anthropic's paper on RLHF, available at https://arxiv.org/abs/2204.05862, gives more details on reinforcement learning from human feedback. RLHF is a technique for training a pretrained language model to behave consistently with human preferences, where the feedback is a ranking of two or more example texts. Claude has been trained using RLHF, and the purpose was to make it a more helpful assistant.